The dcf-model skill in Anthropic's financial-services repository provides a discounting template for its DCF (discounted cash flow) sheet that covers five years of unlevered free cash flow (FCF). The discount periods are 0.5, 1.5, 2.5, 3.5 and 4.5, and each year gets a discount factor and a present value (PV) of FCF. Three terminal rows come after: Terminal FCF, Terminal Value and PV Terminal Value.

```csv
DCF Valuation,2024E,2025E,2026E,2027E,2028E,Terminal
Period,0.5,1.5,2.5,3.5,4.5,
```